The ticket assigned to a pet insurance developer reads only "build the support bot." That is too vague to estimate, prompt or test, and he wants a sensible way to split it up.

The car insurance chatbot in Anthropic's customer support agent guide for Claude Platform divides Claude's work into four key tasks:

1. **Greeting and general guidance:** warmly greet the customer and give general information about the company and the interaction.
2. **Product information:** explain electric vehicle coverage, answer related and follow-up questions, and offer source links when appropriate.
3. **Conversation management:** stay on car insurance and redirect off-topic questions.
4. **Quote generation:** ask questions to determine eligibility, adapt them to the responses, submit the information to the quote generation API, and present the quote.

Adapted to pet policies, the list lets him prompt and evaluate Claude on every task.